`inject($headers)`, called on `TraceContextPropagator::getInstance()`, is the OpenTelemetry call for linking Claude API spans to a PHP application's trace when the Anthropic PHP SDK is not in use. It places the trace context of the currently active span into the request headers held in `$headers`. This applies to Claude API requests sent over raw HTTP or through another client.

```php
use OpenTelemetry\API\Trace\Propagation\TraceContextPropagator;

// $headers holds the headers of the outgoing Claude API request.
TraceContextPropagator::getInstance()->inject($headers);
```